`config: { type: "cloud" }` marks a Claude Managed Agents environment as a cloud environment. In this TypeScript SDK call, `config` also holds a `networking` object of type `limited`, with package managers and MCP servers allowed:

```typescript
const environment = await client.beta.environments.create({
  name: "my-dev-env",
  config: {
    type: "cloud",
    networking: { type: "limited", allow_package_managers: true, allow_mcp_servers: true },
  },
});
```

The result's `environment.id` has the prefix `env_`. A session receives that value in its `environment_id` field at creation.